**`.claude/skills/steward/SKILL.md` and hooks during a watch**

`.claude/skills/steward/SKILL.md` holds a repository's instructions for watches, the ongoing pull request work that Claude Code's `/ship` and `/steward` start. Claude follows the file if your checkout has one. Anyone who can merge to the repository can write it, so those people can shape what runs on your computer with your credentials. Your Claude Code hooks are a second source of code during a watch. They run without asking, and a hook may run a file that Claude has edited.